**Continuity of a Linked billing connection**

A connection in Linked billing, the Claude Platform beta that bills an app's requests to a customer, is held by the customer's entire Claude organization. Two events therefore leave the customer linked. The approver's departure changes nothing, since the connection was never tied to that individual. A fresh approval with other scopes ends the old connection but puts a new one in its place, and Anthropic emails nobody about the swap.